**Adjusting length, streaming and speed on a resend**

An auction site writes lot descriptions with claude-opus-5-5. When a request is refused, a background job resends it to another model. The job wants a larger output limit, no streaming and its own tracking data, and someone suggests turning on fast mode to make up lost time.

Fallback credit on Claude Platform (beta, header `fallback-credit-2026-07-01`) lets the retry redeem the refusal's token with most of those edits. The retry can change `model`, `max_tokens`, `stop_sequences`, `stream`, `metadata` and `service_tier`.

Fast mode is the exception. `speed: "fast"` can be removed but not added, so the job can't turn it on if the refused request lacked it. If the refused request had it, it can stay only where the fallback model has fast mode. The job must also remove `fallbacks` if the original request included that field.